**`evaluated_permission` decides whether a confirmation is accepted**

`evaluated_permission` records the outcome of a tool call's permission check in Claude Managed Agents (beta): `"allow"`, `"ask"` or `"deny"`. Only events with the value `ask` accept a `user.tool_confirmation`, the event that approves or rejects a waiting call. A confirmation aimed at an event with any other value is rejected by the API with a 400 error. Calls that the server denied under the `auto` policy fall in this group, and your client cannot override them.